Text, image, video and carousel ads for X can be built from Claude, together with the campaigns and ad groups for X Ads (Twitter Ads), according to a Claude marketplace listing. Each change is held until the user approves it, the listing says. The tool doing the building is Markifact's X Ads (Twitter Ads) MCP, used by the plugin named X Ads by Markifact.